**Q: Is it fair to say Hebbia cares about prompt caching mainly for follow-up questions?**

Follow-ups are the use its Claude customer case study singles out. Claude's prompt caching speeds up requests that repeat the same input, such as an unchanged document, and the case study calls it key for follow-up questions, where users need rapid iterations on their analysis. Hebbia Product Manager Divya Mehta said, "Customers want the best answer in the fastest amount of time," and added: "With prompt caching, the minute users ask a follow-up question, we can load responses instantly." The case study expected this speed to let users explore different angles in real time.